**Exercise: convert a gateway configuration from InvokeModel to `rawPredict`**

A self-hosted Claude Managed Agents server uses a model gateway, run by your own team, that accepts Amazon Bedrock's InvokeModel format with one long-lived key. The settings name the key's environment variable and never its value:

```yaml
inference:
  provider: gateway
  gateway:
    url: "https://llm-gateway.example.com/v1/model/{model}/invoke"
    format: bedrock-invoke
    model_map:
      claude-sonnet-5: "us.anthropic.claude-sonnet-5"
  credentials:
    supplier: env
    env: { var: LLM_GATEWAY_KEY }
    send_as: { header: x-api-key }
```

**Task.** The gateway now accepts the `rawPredict` format of Claude Models on Google Cloud (Google managed), and one agent has begun to name `claude-opus-5-6`. Decide what changes and what stays.

**Solution.** Only the `gateway` block is replaced:

```yaml
inference:
  gateway:
    url: "https://llm-gateway.example.com/v1/projects/my-project/locations/global/publishers/anthropic/models/{model}:rawPredict"
    format: vertex-raw-predict
    model_map:
      claude-opus-5-6: "claude-opus-5-6"
      claude-sonnet-5: "claude-sonnet-5"
```

**Reasoning.**

1. The URL ending follows the format. The old `https://` route had to end in `/invoke`, and the new route has to end in `/{model}:rawPredict`.
2. The map gains a second entry. Under the `gateway` provider the server refuses a model with no `model_map` entry, so the agent that names `claude-opus-5-6` would be refused without that line.
3. Values remain quoted, as in every format. This format adds one restriction: no colon may appear inside a value.
4. The `credentials` block is untouched. The server continues to send the gateway's own key from `LLM_GATEWAY_KEY` and gets no Google credential.